Marco, a systems administrator at a university lab, wants the security group's rules for Claude Code to be applied after the telemetry group's. He also notices that a draft he saved as `security.json.bak` has no effect.

Both points follow from how Claude Code reads file-based managed settings, the organization policy stored in a machine's system directory. Claude Code merges `managed-settings.json` first. It then merges every `*.json` file in the neighboring `managed-settings.d/` directory in alphabetical order. Numeric prefixes give Marco control over that sequence: `10-telemetry.json` is merged before `20-security.json`.

His draft does nothing because Claude Code ignores any file in `managed-settings.d/` whose name doesn't end in `.json`. Hidden files are ignored too. Renaming the draft to `20-security.json` brings it into the merge, after the telemetry file.